A developer contributing to Claude Code plugins wants users to be told when their wallet data has finished loading into Tres Finance, so they know when checking balances makes sense. The TRES Finance plugin's `tres-data-collection-commit` skill describes this as a future enhancement that is not implemented in v1. The idea is for the skill to optionally wait until the Commit (the on-chain data-collection job) completes.

The proposed method is to poll `internalAccount.status` until two conditions hold: every targeted wallet is back to `READY`, and `lastSyncedAt` is newer than the time the commit was triggered. At that point the user would be notified that the balance validation skill, `tres-asset-balance-validation`, can safely be run. In v1 the skill instead exits after triggering, because full-data commits can take a long time and synchronous polling inside a chat is painful for long runs.